Spotting a broken link, a typo or a small bug in the Model Context Protocol (MCP) specification or docs does not oblige a non-member of the `modelcontextprotocol` organization to push a branch. A description of the fix is all that is needed for a member or maintainer to be able to take it on. Anything beyond such a fix belongs in the relevant working group's channel, or in `#general`. The small fix itself is filed as an issue through the specification repository's "Report a bug" form.